Two kinds of Claude organization are left out of one particular set of Admin API endpoints: every Claude Console (Claude Platform) organization, and any Claude Enterprise (claude.ai) organization that has HIPAA readiness enabled. All remaining Claude Enterprise organizations can use them. The endpoints with this availability pattern are the ones for Claude Academy enrollments.